Twenty turns into a Claude API conversation, an application may need to hand Claude a new operator rule or a piece of updated state. Rewriting the top-level `system` field would disturb the cached prefix, so the better move is to leave it alone and append the rule to `messages` with `role: "system"`. The rule keeps operator authority there. This technique, the mid-conversation system message, works only on models that support it. Its position is constrained: never first, only after a user message or an `assistant` message that ends in server-tool use, and either at the end of the array or directly before an `assistant` turn.